Taking a Claude Design template or design system out of an organization's shared gallery by unpublishing it produces an entry in the Compliance API activity feed, which `GET /v1/compliance/activities` lists. To learn which item left the gallery, read the ID in `design_project_id`, a value shaped like "design_proj_01HX...". The entry's `type` is `design_project_unpublished`.